The Capabilities page of the Claude Console, at `https://platform.claude.com/settings/capabilities`, holds an organization's web search and web fetch settings. These settings also take effect in Claude Managed Agents sessions. When an admin turns one of the tools off there, the agent's calls to that tool (`web_search` or `web_fetch`) return an error result to the agent. The session itself does not stop; it continues after the failed call.